**`credential_read_only` and `credential_host_in_use` (Claude Tag API)**

These two codes concern read-only credentials in a Bundle, which are changed in claude.ai. Both come from the Claude Tag API, a beta for Claude Enterprise organizations only.

`credential_read_only` (status `400`) answers an attempt to update or delete one:

```text
the credential is read-only; it is changed in claude.ai
```

`credential_host_in_use` (status `409`) answers a request whose hosts overlap with one:

```text
allowed_hosts: covers a host that a read-only credential of the bundle also covers
```

For the overlap, `error.details.credential_id` holds the read-only credential's ID. Drop the host from your request, or remove it from that credential in claude.ai.